**`smart-urgent-detector.ts`**

`smart-urgent-detector.ts` is the complex-logic listener example in the email-agent demo of `anthropics/claude-agent-sdk-demos`, with id `smart_urgent_detector` and event `email_received`. Its TypeScript handler gets an urgency score, capped at 10, from the file's helper `calculateUrgency`. Below 6 it returns silently. At 6 or 7 it notifies with normal priority, and from 8 upward it notifies with high priority and stars the email. A second helper, `getUrgencyEmoji`, picks the emoji.

```typescript
const urgencyScore = calculateUrgency(email);
if (urgencyScore < 6) return;

const isHighPriority = urgencyScore >= 8;

await context.notify(
  `${getUrgencyEmoji(urgencyScore)} ${urgencyScore}/10 urgency: ${email.subject}`,
  {
    priority: isHighPriority ? "high" : "normal"
  }
);

if (isHighPriority) {
  await context.starEmail(email.messageId);
}
```